**Sign in again** was added to the Admin Console's message for an expired session in Claude for Government release 2026.12.07.1. It opened sign-in in a new tab, so the page kept what had been typed. The release also changed open Admin Console tabs to reload after a different account signs in on the same browser.